**Who encodes the PDF?**

A `document` content block whose `source` has type `base64` needs encoded data, yet a developer using the `ant` CLI for the Claude API never has to produce it. Putting a file reference in `data` is enough, as in this block for the `--message` flag of `ant messages create`:

```text
{type: document, source: {type: base64, media_type: application/pdf, data: "@./scan.pdf"}}
```

`ant` works out the file's type and converts binary content to base64 on its own. If you'd rather fix the encoding yourself, `@data://` forces base64 and `@file://` forces plain text.